**Skipping a generation: Claude Opus 4.8 straight to Claude Fable 5.2**

*We never adopted Claude Opus 5. What's the procedure from 4.8, and what wins if the advice conflicts?*

For code on Claude Opus 4.8 or earlier, first learn the changes specific to Claude Opus 4.8, then work through the Claude Opus 5 to Claude Fable 5.2 migration steps with `claude-opus-4-8` as the model ID being replaced:

```python
model = "claude-opus-4-8"  # Before
model = "claude-fable-5-2"  # After
```

Where the two sets differ, the Claude Opus 4.8 guidance takes precedence. Its changes include thinking running on requests that omit the `thinking` field, a prompt caching minimum of 512 tokens instead of 1,024, and no Priority Tier support on Claude Fable 5.2. Models earlier than Claude Opus 4.8 have extra steps.